One invoice can reach a business twice, first as an emailed PDF and later as a line on the vendor's statement under a different reference. If each is staged as its own bill, both get paid, and the vendor seldom phones to report the overpayment. That scenario is why the ap-processor skill, part of Anthropic's Small Business plugin, describes duplicate payment as both the costliest thing that goes wrong in accounts payable and a quiet one.